The ICD-10 connector for Claude provides six tools for ICD-10-CM diagnosis codes and ICD-10-PCS procedure codes:

- `search_codes` finds codes by description or by code.
- `lookup_code` retrieves the details of a known exact code.
- `validate_code` checks existence and HIPAA transaction validity.
- `get_hierarchy` returns the code family tree under a category prefix.
- `get_by_category` navigates diagnosis codes by chapter or 3-character category.
- `get_by_body_system` retrieves procedure codes for an anatomical system.